"Which account am I supposed to use?" wonders a freelancer testing a pet-grooming appointment agent. She never created a user, yet she wants to see her local session in a browser.

No account of her own is needed. With the mock sign-in provider running on the Docker Compose development stack of self-hosted Claude Managed Agents, a demo administrator named **alice** is available. The steps are:

1. In a browser on the same machine that runs the stack, open `http://127.0.0.1:8400/`.
2. Click **Continue with SSO**.
3. Select **alice**.

She is then in the server's console, where **Sessions** in the sidebar leads to her session.

The provider gives an administrator's token to anyone who reaches it. On Docker Desktop that covers the sandbox containers, and under some Docker Engine releases before 28.3.3 it covers machines on her network. She therefore keeps only throwaway data in this stack.